The adaptive mode of thinking (Claude's internal reasoning before a reply) hands the choice of when to think, and how much, to Claude, which decides dynamically. It is the recommended mode in the Claude API for Claude 4.6+ models. That group covers Fable and Mythos 5/5.1/5.2, Opus 4.6 and later, and Sonnet 4.6 and later. Adaptive mode can be combined with the `effort` parameter for cost-quality control. In the Anthropic Go SDK, the mode is selected through the `OfAdaptive` variant of `anthropic.ThinkingConfigParamUnion`.